The `tools` list of a Claude Messages API request is where web search gets enabled. Adding a `web_search` tool there, in a call to `/v1/messages`, gives Claude access to real-time web content with citations. Configuration lives on the same tool entry: `max_uses`, domain lists and `user_location` are all set on it. If searches go past the `max_uses` maximum, the result block reports the error code `max_uses_exceeded`.